`client.messages.create()` returns a complete `Message` object from the Claude Messages API, and the Anthropic SDK can return an identical object while streaming internally. The create call is spelled `client.Messages.New()` in Go, `client.messages().create()` in Java and Rust, `client.Messages.Create()` in C#, and `$client->messages->create()` in PHP. Internal streaming suits code that doesn't process text as it arrives. It matters most for requests with large `max_tokens` values, because the SDK requires streaming for those to avoid HTTP timeouts.